**How do I flip a repo from read-only to writable, or back, in a Claude Tag Bundle? Writing this in Java.**

Send both repository lists in the request. The Claude Tag API (beta, Claude Enterprise organizations only) has `repositories` for write access and `read_only_repositories` for read-only access. Java and PHP name the second one `readOnlyRepositories`. C# and Go use `Repositories` and `ReadOnlyRepositories`.

Sending one list alone gets status `400` in these cases:

* `repository_read_only`: you sent only `repositories`, and an added entry covers a repository that's read-only in the Bundle.
* `repository_writable`: you sent only `read_only_repositories`, and an added entry names a repository that the Bundle grants write access to.

An entry counts as added if it isn't in the same list in a current read.